**Top-level object is closed, yet a nested one triggers a 400. Why?**

*The outer object has `additionalProperties` at `false`. An inner `address` object has it at `true`.*

The rule holds for every object in a Claude structured outputs schema, nested ones included. Each needs `"additionalProperties": false`, and any other value makes the Claude API return a 400 error. You can still use `required` to list an object's mandatory keys. The corrected inner object looks like this:

```json
{
  "type": "object",
  "properties": {
    "city": { "type": "string" },
    "country": { "type": "string" }
  },
  "required": ["city", "country"],
  "additionalProperties": false
}
```

JSON outputs and strict tool use (`strict: true` on tools) both follow this rule. Some schema rules and limits are different for Claude 5.5 and earlier models.